**Where to start with the Zoom Video SDK in Vue 3 or Nuxt 3**

A developer adding Zoom Video SDK sessions to a Vue 3 or Nuxt 3 app has one official starting repository that covers both frameworks. The Zoom plugin, a Claude plugin for planning, building and debugging Zoom integrations that lives at `partner-built/zoom-plugin` in anthropics/knowledge-work-plugins, points to it in its framework-integrations guide. The branch to use is `main`, and the repository is zoom/videosdk-vue-nuxt-quickstart.